Two teammates filed separate bugs against the same document-reading agent. One, using an earlier model with a 200K-token window, reported that the Claude API rejected a request mid-task. The other, on a 1M-token window, reported a finished run with weak recall of early files. Their manager assigned the tickets to different people.

The Claude Cookbook's baseline agent run, published March 20, 2026, traced both failures to one cause: the context filled with hundreds of thousands of tokens of file content, most of it already processed and noted. That run ended at 335,279 tokens, of which about 322,946 (96.3%) were file-read results. Only the surface differs: a hard stop at 200K, and context rot (recall declining as tokens accumulate) at 1M.

The manager can merge the tickets and apply compaction, tool-result clearing or memory, each of which keeps the working set small.